A design system generated by standalone Claude Design (claude.ai/design) from an organization's uploaded assets typically has four parts. The color palette holds primary, secondary, and accent colors extracted from the assets. Typography covers font families, sizes, and weights. Components are buttons, cards, navigation elements, and other reusable UI patterns. Layout patterns describe spacing, grid systems, and page structures.